**When Claude falls back to `initialize`**

A remote Model Context Protocol (MCP) server built for specification version 2026-07-28 can still find Claude connecting with `initialize`, the older handshake. Two conditions lead Claude to fall back after asking about versions: the server took longer than a second or two to answer, or its `supportedVersions` list didn't contain `2026-07-28`. Claude puts that question through `server/discover`, so a fast and complete answer to `server/discover` is what lets Claude pick 2026-07-28. Separately, some Claude connections use `initialize` without asking first.